Code that archives the text of each page Claude fetched through the Messages API needs three values, all found in one result block:

```json
{
  "type": "web_fetch_tool_result",
  "tool_use_id": "srvtoolu_01234567890abcdef",
  "content": {
    "type": "web_fetch_result",
    "url": "https://example.com/article",
    "content": {
      "type": "document",
      "source": {
        "type": "text",
        "media_type": "text/plain",
        "data": "Full text content of the article..."
      },
      "title": "Article Title"
    },
    "retrieved_at": "2025-08-25T10:30:00Z"
  }
}
```

The text is in the document's `source.data`, the address in `url` and the time in `retrieved_at`. Its partner, with a matching `id`, the `name` `web_fetch` and the requested `url` in `input`, is the `server_tool_use` block.